The external contributor review workflow in the Claude Code Action solutions guide (`docs/solutions.md` in anthropics/claude-code-action) carries a warning: "As written, this doesn't run Claude on pull requests from forks, which is where first-time contributors' pull requests come from." The guide tells readers to consult the action's Security documentation before they allow fork pull requests. Claude Code Action skips pull requests from forks unless `allow_fork_prs` is `true`.